**Review questions for a merchant agent's structure**

These questions compare an existing merchant agent with the reference design in anthropics/commerce-agents, as set out in the commerce-architecture skill of the commerce-builder plugin.

*Who owns the conversation?* In the reference, one model does, with no router, classifier or hand-off. `MerchantAgent.stream_turn` in the runtime's `orchestrator.py` runs a turn, as `ShoppingAgent.stream_turn` does for the shopping role. The model reads the cached prompt, calls tools (concurrently within a round), and finishes with text plus presentation calls.

*What touches the deployment's systems?* Only the backend class for the role should, which is `MerchantBackend` here and `StorefrontBackend` for a shopping agent. Whatever a backend returns is fenced before the model reads it.

*Is the backend complete?* `MerchantBackend` in `merchant_agent/backend.py` has 16 abstract methods. Half are reads: performance (3), catalog (2), inventory and order health (2) and pricing (1). Half form the change lifecycle: five `stage_*` methods, `get_pending_changes`, `apply_change` and `discard_change`. Defaults exist for `execute_analysis_query`, `get_analysis_schema` and `get_merchant_context`.

*Is each rule in the right layer?* Rules about filling in one call's arguments belong in the tool description (`build_tools` in `tools/registry.py`). Rules for most turns, including cart and checkout, the staged-write contract, presentation grammar, tool order and trust rules, belong in the static prompt (`build_static_system` in `prompt.py`). Multi-step procedures for a minority of requests belong in skills loaded on demand. A rule that the core journey needs on most conversations moves a layer down.

*Are the skills well formed?* Each should be a directory with a `SKILL.md` that has `name` and `description` frontmatter and then the body, the format that `parse_skill_md` in `commerce_common/skills.py` reads. The description names the request class without sample utterances.